The outer loop `for await (const messageStream of runner)` runs once per turn of a streaming beta tool runner in the Claude TypeScript SDK (`client.beta.messages.toolRunner` with `stream: true`). Its safety checkpoint is the line right after `finalMessage()` resolves. The complete message is available there, and the runner has not yet executed the tools that the turn requested, so a `break` or `throw` leaves the loop with those tools untouched.

```typescript
for await (const messageStream of runner) {
  for await (const event of messageStream) {
    // handle stream events
  }
  const message = await messageStream.finalMessage();
  if (message.stop_reason === "refusal") break; // exits before tools execute
}
```